**Building a live dashboard for Claude Managed Agents sessions. Can it tell when the agent is reasoning, and can it print the thoughts?**

It can detect the reasoning, but the event it receives has nothing to print. A Managed Agents session reports thinking with `agent.thinking`, one of the session events. The event tells you that the agent is thinking, meaning it is working through the problem before it answers, and it contains no text.

For your dashboard, treat `agent.thinking` as a signal, for example to switch on a "thinking" indicator, and don't try to parse words out of it. An `agent.thinking` event without text is normal. Thinking is always on in Managed Agents, so your event handler should be ready for this type in any session.